An outdated self-hosted runner can stop you from rewinding a Claude Code cloud session to an earlier message. When the runner has a Claude Code version older than v2.1.246, using **Rewind to here** on any message other than the newest fails. The remedy lies with the people who operate your organization's runners, who need to upgrade them. The error shown in this situation is "Can't rewind to this message".